Prompt caching in Claude, the feature that reuses processing saved from earlier requests, requires exact matches. It is therefore useful only when an application repeatedly sends the same content. That condition is met extremely frequently in two kinds of software: conversational applications, where each follow-up request includes the earlier messages, and document analysis workflows, where users refer to the same document again.